A cloud thread in a Claude project is a task that Claude runs as a cloud session. Projects, in public beta on Pro, Max, Ultra, Team, and Enterprise plans, let Claude coordinate related work from one conversation by starting a thread for each task. Skills, MCP servers, plugins, and tools that exist only on your own machine aren't available to a cloud thread. A thread that Claude runs on your computer through Remote Control behaves differently: it works with whatever is installed on that computer.